A portfolio manager asks how much extra a buyer of the whole company might pay over what public-market peers suggest. An analyst can answer with the implied control premium, as derived in the valuation-methodologies reference of the initiating-coverage skill, in the equity-research plugin of Anthropic's anthropics/financial-services repository.

The method applies two EV/EBITDA multiples to the target's last-twelve-months (LTM) EBITDA: one from precedent M&A transactions and one from trading comps, the publicly traded peers. Each gives an enterprise value (EV). The precedent EV is divided by the trading EV, and 1 is subtracted. The reference's illustrative example:

```
Implied EV (Precedent) = $450M × 13.0x = $5,850M
Implied EV (Trading) = $450M × 11.0x = $4,950M

Implied Control Premium = $5,850M / $4,950M - 1 = 18%
```

Both lines use the same $450M, so the 18% comes from the gap between the multiples.